Status codes 400, 404 and 403 each point to a different problem with `anthropic-workspace-id`, the header that names the workspace for a Claude API request made with a Developer API key.

| Status | Error type | Cause |
| --- | --- | --- |
| 400 | `invalid_request_error` | The value isn't a valid workspace ID, or a key scoped to the organization sent no header |
| 404 | `not_found_error` | The workspace is outside the key's reach |
| 403 | `permission_error` | The key owner's role in that workspace doesn't allow the request |

Check the status first, then look at the header value, the key's reach or the owner's role accordingly.